An application on Claude Platform that lacks an approved user profile for Enterprise Frontier Safeguards (EFS) has two possible routes to one profile that covers all of it. Which route applies turns on whether you were asked about your end users. That question isn't guaranteed to appear; the Claude Console might present it as you enable EFS on a workspace or create a workspace with EFS already on.